Marcus, a financial analyst, opens Claude Desktop and sees a window asking whether to accept settings from his company. He presses Esc to get past it, and the app closes. On the next launch the window is back.

His company configures Claude Desktop through a bootstrap server, an HTTPS endpoint that returns each user's configuration. When its response first delivers a value that needs user consent, such as one naming a local command, the app opens the **Apply settings from your organization?** dialog and lists each pending value. Nothing in that response takes effect while the dialog waits, including values that need no consent.

Clicking **Quit**, pressing Esc, or closing the dialog quits the app, which asks again the next time it opens. To continue, Marcus reviews the listed values and clicks **Allow**. That records his approval and applies the whole response.